Atmosphere is what a background should supply, where that is relevant, under the frontend prompt guide from Anthropic's AWS re:Invent 2025 demo, so Claude is told to replace plain solid colors with designed, contextually appropriate ones. Depth comes from layered pseudo-elements, scalable textures from SVG patterns, geometric patterns from CSS Grid, and parallax effects from fixed positioning, with animated CSS gradients completing the five core techniques. They are set out in the `<use_creative_backgrounds>` block of `prompts/FRONTEND_AESTHETICS_GUIDE.md` in the archived repository `anthropics/riv2025-long-horizon-coding-agent-demo`.